**`clock.advance` and `clock.set` on the Claude Code mock clock**

`clock.advance` and `clock.set` move the mock clock that `mock.clock(on)` creates in a test for a Claude Code mod. `await clock.advance(1000)` goes forward by 1000 milliseconds and runs each timer that comes due. `await clock.set(5000)` goes forward to the value 5000, just as `advance` would. An `advance` call resolves only after the due timers have run, so an `expect` on the following line sees what they did.

```typescript
const clock = mock.clock(on)
await clock.advance(1000)
await clock.set(5000)
```